# Briefing: Anthropic's "thinking partner" article on the Claude apps

**What was published.** On November 20, 2025, Anthropic released an article about the Claude apps titled "What's new in Claude: Turning Claude into your thinking partner." It looked back at features shipped over the past few months, naming memory, voice and file creation among them, and argued that together they add up to something bigger: Claude as a thinking partner.

**The argument.** Anthropic's premise was that a person's best work does not happen all at once. It begins as a rough idea and takes shape through conversation, iteration and building. A thinking partner, in Anthropic's sense, does more than answer questions: it stays with the user "through the messy process of thinking and building."

**Memory.** According to the article, a good thinking partner does not make someone start from scratch each time. Memory is the feature that keeps track of a user's preferences, projects and working style, so that context carries forward from one conversation to the next. Anthropic gave two examples of things Claude will remember once told: that the user prefers prose over bullet points, and that the user is planning a Q1 launch.

**Voice.** Anthropic observed that some ideas need to be talked through before they are ready to be written down. Voice mode serves that stage by letting users hold natural conversations with Claude on mobile. The uses Anthropic listed for it were brainstorming, quick questions and working through problems.